Testing is a separate stage at a small studio, and its scrum master wants a board that can gain a stage for it and lose it again later. Scenario 7 of the Canopy `BUILD_PLAN.md` (archived repository anthropics/riv2025-long-horizon-coding-agent-demo) requires this of Canopy, a JIRA-like project management app.

Under Project Settings > Workflow, the tester adds a column named "QA Testing" between In Review and Done and gives it a WIP limit, a cap on work in progress, of 3. Back on the Board, the column must appear, and dragging an issue into it must update the issue's status. Clicking the column header allows an inline rename, here to "QA". Deletion has an order: the column's issues are moved to Done first, then the column is deleted and must vanish from the board.